**Downgrade: replaying Claude Fable 5.1 thinking to an older model**

A downgrade, in Claude API preserved thinking, means sending `thinking` blocks to a model that cannot read them, for example Claude Fable 5.1's blocks replayed to Claude Opus 5 or Claude Fable 5. The request still succeeds, and what is lost is that reasoning for that one request. The API leaves the unreadable blocks out of the call and does not bill the dropped tokens. It never edits your `messages` array, so the blocks remain in your history.